No error appears, yet the whole conversation is gone: that is the outcome when a Claude API message thread is started from a summary that was never written. Threshold compaction (beta) can stop at its token trigger without producing text, and the API silently ignores the resulting block if you use it to seed a new thread. Only requests that send the `compact-2026-09-04` beta header get a 400 error in this situation. The thing to refuse as a starting point is any `compaction` block with `content` set to `null`:

```json
{ "type": "compaction", "content": null }
```